To measure Claude usage across a Claude Enterprise organization as it happens, or to keep an archive that fills without repeated calls to the Compliance API, let Anthropic push transcripts to the organization's own server. For archival, the server saves each transcript when it arrives and always returns `allow`, so its verdicts never stop a request. These uses, known as prompt telemetry and real-time transcript archival, run on Inference hooks.